**Four log entries for a fallback credit mismatch**

`anthropic-beta` headers make up half of what to log when a fallback credit retry on Claude Platform doesn't match its refused request. The full set is four items: the refused request's body, the retry's body, and the `anthropic-beta` header of each. Fallback credit (beta, `fallback-credit-2026-07-01`) redeems a refusal's token on a retry to another model, and a beta present on only one request can fail the match with the same message as a body difference. Key order and whitespace play no part in the match and can be ignored.